API tracing and SDK tracing overlap on four items when they record OpenTelemetry data for Claude Platform. Each one captures requests to the Messages API, requests to the Message Batches API, requests to the Sessions API, and token usage. SDK tracing is the option set up in code with the Anthropic SDK, while API tracing is the one set up by adding a destination in the Claude Console or with the Admin API.